The owner of a small accounting practice is near the end of adding Claude to Slack. She expected to choose a spending cap, but the screen asks her to purchase something first.

What she sees is the **Buy usage credits** step in Claude Tag setup. It appears in place of the spend limit picker on the **Launch Claude Tag** step when an organization pays by card in US dollars and has no credits loaded. Her practice matches both conditions.

She can load credits now, or select **Skip** to continue without them. Skipping has a consequence: nothing runs in channels until the balance is funded.

Her friend at a larger firm never saw this step, which is expected for some organizations. Invoiced organizations, and those billing in other currencies, see the spend limit picker regardless of their balance.